**Tokenizer change from Claude Opus 4.6, 4.5 and 4.1**

The tokenizer, which splits text into tokens, differs between Claude Opus 5.6 and Claude Opus 4.6, 4.5 or 4.1. A given passage can need up to about 35 percent more tokens on Claude Opus 5.6. Three things should get extra headroom as a result: `max_tokens` (Java, PHP: `maxTokens`; C#, Go: `MaxTokens`), compaction triggers, and cost estimates. If your application estimates token counts on the client side, compare those estimates with token counting.